`compaction_control` is the Anthropic Python SDK parameter (SDK 0.74.1 or later) that turns on SDK-based context compaction for `tool_runner`, meaning conversation history is swapped for a summary when it grows too large. Its `context_token_threshold` key sets the token count at which this triggers. The Claude Cookbook of November 24, 2025 uses this configuration:

```python
compaction_control={
    "enabled": True,
    "context_token_threshold": 5000,
}
```

The value 5,000 is a demonstration setting. SDK-based compaction is useful with older models, or when a different, cheaper model should write the summaries. With Opus 4.6, the cookbook recommends server-side compaction, which needs no SDK-level configuration.